`prefix_mismatch_behavior` has no single default on the Claude API: the default differs by model and by surface. The field determines how a failed preserved-thinking prefix check (the test that history before a thinking block is unchanged) is handled, so leaving it unset in production is a pitfall. An unset field can mean the check is only recorded, and a later request can get a 400 instead. Set a value explicitly, such as `"error"` or `"drop_block"` (which needs `adaptive` thinking), and monitor the entries or the 400s.